Calling `client.beta.deployments.create(...)` in the Python SDK sets up a Claude Managed Agents (beta) scheduled deployment and returns the deployment object. The keyword arguments name the deployment, identify the agent and environment, enable async tools, list the events that start each run and give the cron schedule. The SDK adds the `managed-agents-2026-04-01` beta header automatically.

```python
deployment = client.beta.deployments.create(
    name="Weekly compliance scan",
    agent=agent.id,
    environment_id=environment.id,
    async_tools={"type": "enabled"},
    initial_events=[
        {
            "type": "user.message",
            "content": [{"type": "text", "text": "Run the weekly compliance scan."}],
        },
    ],
    schedule={
        "type": "cron",
        "expression": "0 20 * * 5",
        "timezone": "America/New_York",
    },
)
```